An agricultural-sensor startup keeps its code in private repositories that no model has read. Its developer asks whether Anthropic's cost comparisons among Claude models hold up, since the test problems are on the open internet.

Anthropic checked this for SWE-bench Pro, a public coding benchmark whose tasks models can partly reproduce from training, an effect called recall. A model judge found strong signs of recall on some problems, and Anthropic recounted its cost and score comparisons without them. Each comparison pointed the same way afterward and each tie remained a tie. Score gaps shifted by less than 2 points, and no cost ratio changed by more than 11% of its value.

Recall is still not ruled out, because models might also have seen problems that the judge did not flag. The developer can use the comparisons to shortlist, then test on the private code.